Maren supports a small engineering team, and twice this month a colleague's Claude Code session lost access to an MCP server because it was waiting for a sign-in that nobody noticed. She wanted one place to check for things the session needed from its user.

The Claude Code command `/notifications` serves that purpose. Typed at the start of a message, it lists the notifications for the current session, such as a login that is about to expire or an MCP server that needs you to sign in.

```
/notifications
```

Two conditions apply. The command requires Claude Code v2.1.348 or later, and it is rolling out gradually, so being on a recent enough version does not guarantee it. Maren told her colleagues to type `/` and look for `/notifications` in the command menu before relying on it.